**I deleted my "always answer in tables" instruction from Claude's Settings, so that clears it everywhere, right? One older chat is where I first typed the rule.**

Not everywhere. Deleting it in Settings is the correct way to remove a standing instruction, the kind saved there to apply to future chats. An instruction you typed directly into a chat is a separate thing: it stays in that conversation and has to be undone there. Go back to the older chat and send something like:

```
You can stop answering in tables now. Answer in whatever form suits the question.
```

If you put the rule in both places, cleanup takes two steps: delete the instruction in Settings, and cancel it by message in the chat where you typed it.